An account briefing built from Common Room data may leave out whole headings, and that is by design. Claude is told to include a part of the briefing only when Common Room returned data for it and to drop the rest. Each fact that does appear has to originate in a tool call. Both requirements are in Step 6, Produce Output, of the Common Room plugin's account-research skill in Anthropic's knowledge-work-plugins repository.